**Is there a beta flag to get brief status lines from Claude Fable 5.2 between tool calls?**

Yes. Set `display: "updates"` in the `thinking` configuration of your Claude API request and send the `thinking-display-updates-2026-08-18` header, because this option is in beta. Claude Fable 5.2 writes progress updates between tool calls, saying what it found and what it is doing next, and with `"updates"` you receive a short summary of each one. The summaries arrive in `thinking` blocks, not `text` blocks, so your client has to render the non-empty `thinking` blocks. If you leave `thinking.display` at its default of `"omitted"`, the text of those blocks is empty.